When a student brings up a midterm, final, quiz or other exam that is coming up, the Studytote plugin for Claude has a skill intended for that situation. Working from the syllabus, lecture notes and weak topics that belong to that student, it produces two things: practice questions and a plan for revising. Studytote's marketplace listing on claude.com calls this skill exam-prep.